**Q: My Google credentials keep expiring in the middle of long Claude Code sessions and I have to stop and log in again by hand. Can that be automated?**

Yes, with the `gcpAuthRefresh` setting. When Claude Code on Google Cloud's Agent Platform (formerly Vertex AI) finds that your GCP credentials are expired or can't be loaded, it runs the command you configured and then retries the request. Add it to a settings file such as `~/.claude/settings.json`:

```json
{
  "gcpAuthRefresh": "gcloud auth application-default login",
  "env": {
    "ANTHROPIC_VERTEX_PROJECT_ID": "your-project-id"
  }
}
```

Placement matters. In project settings such as `.claude/settings.json`, the command runs under the same workspace trust rule as hooks in settings files, and that includes `-p` sessions in folders you've never trusted.